`invocationMode` was a field on tool definitions proposed in #1391, an earlier version of Model Context Protocol (MCP) proposal SEP-1686 (Tasks, created 2025-10-20). It would have marked a tool as supporting synchronous execution, asynchronous execution or both. Proposal #1391 focused only on tool calls, and it would also have added dedicated fields to the tool call request and response structures, along with server-side capability declarations for async tool execution. The design was rejected in favor of the more general task primitive.